Verification Portal sign-in deserves care during an Enterprise Frontier Safeguards (EFS) platform application on Amazon Bedrock. The right Anthropic organization is the one that will hold the user profiles, which identify the platform's end customers to Anthropic. After signing in, the applicant links its AWS account, applies to be a platform, and accepts the EFS terms for customer use. The link between AWS account and organization cannot be undone by the applicant afterward.